Mid-conversation tool changes are a beta Claude Messages API feature that lets a developer change which tools Claude can use between turns while keeping the cached prompt prefix intact. The feature exists because of where tools sit in prompt caching. The `tools` array comes first in the cached prefix, so editing that array invalidates the prompt cache for the entire conversation. Tool changes run on the models that support mid-conversation system messages, such as `claude-opus-5-6`.